**Verify, Add and the Admin API validate call for CMEK**

**Verify** in the Claude Console, **Add** on claude.ai, and the Admin API's validate call are three entry points to one check on a customer-managed encryption key (CMEK). Whichever one you use, Anthropic tests the key the same way. The Claude Console reports a failed check as **Connection failed**. The causes to investigate depend on where the key lives: AWS KMS, Google Cloud KMS, or Azure Key Vault.